Kofi manages permissions for a retailer's Google Cloud project and prefers to grant as little as possible. A colleague deploying Claude Desktop on 3P asks what the app needs in order to call Claude models on Google Cloud's Agent Platform (formerly Vertex AI).

Each authenticated principal needs permission to call the model. On the project's **IAM** page, Kofi grants the **Vertex AI User** role, `roles/aiplatform.user`. Who receives it depends on the authentication approach. With a service-account key file, the role goes to the service account. With in-app Google sign-in, it goes to the Google group that contains the users.

Kofi's organization can use a narrower custom role in its place, provided that the role includes at minimum this permission:

```
aiplatform.endpoints.predict
```